The four tool context approaches on Claude Platform (tool search, programmatic tool calling, prompt caching and context editing) aren't mutually exclusive. Each one solves a separate part of the problem, which is why a developer can use them together. In one long-running agent, for instance, tool search loads fewer tool definitions, prompt caching amortizes the cost of the definitions that remain, and context editing trims stale results as the conversation grows.